A team with a Java service and a C# service would see very different numbers for the same Claude SDK milestone: Java SDK 3.0.0 and C# SDK 13.0.0. TypeScript and PHP reached 1.0.0, while Python, Go, Ruby and the `ant` CLI reached 2.0.0. All of these came out on October 21, 2026, and what they had in common was the API version they sent by default, `2026-10-21`, released that same day.